**A Whiteboard Conversation About Blocking a Tool Call in Go**

Priya had built a support agent on the Anthropic Go SDK's beta tool runner, the component that handles the tool use loop automatically. Tomás was reviewing her plan to let a human veto outgoing email.

**Priya:** My idea is to watch the loop. When Claude asks for `send_email`, I inspect the request and skip it if the operator says no.

**Tomás:** The Go runner doesn't offer that opening. It always runs the tools, then appends the assistant message and the tool results. Code in your loop can't deny a call.

**Priya:** Then I'll edit `runner.Params` once I see the call.

**Tomás:** Those edits only reach later requests. The call you wanted to stop still executes.

**Priya:** So where does the veto live?

**Tomás:** Inside the tool's handler, the function you register for the tool. The runner is certain to call it, so put an approval gate at the top, ahead of the line that sends the message.

**Priya:** And if the operator refuses?

**Tomás:** Return an error from the gate. Claude gets it as a `tool_result` with `is_error: true`, and the sending code is never reached.

**Priya:** My approval function writes to a shared map of pending decisions. Is that fine?

**Tomás:** Only if it tolerates parallel callers. Handlers for a single turn run concurrently, so two email calls in one turn can be inside your gate at the same moment. Guard the map.

**Priya:** One more thing. I was going to drop `MaxIterations` now that a person is involved.

**Tomás:** Leave it set. The gate decides whether one piece of work happens. `MaxIterations` is what bounds the loop as a whole.